**Q: When running the `eval-audit-and-sweep` skill on tau2-bench, how does Claude know which tasks to pick and how to change the thinking and effort settings?**

Both answers are in the skill's tau2-bench companion file, `references/tau2-bench.md`, from Anthropic's "Picking the Right Model" workshop. For task selection, it gives Claude the 20 difficulty-stratified airline tasks to pass as `--task-ids`. For the inference settings, it says exactly where to patch `llm_agent.py` so that `thinking` and `output_config.effort` are injected via environment variables. These two parameters correspond to extended thinking and effort, which the workshop's sweep varies along with the model on Sierra's tau2-bench.